"We never told it to ask each time, so why is it waiting?" wonders the developer of a community choir's sheet-music library, whose agent renames files and occasionally halts for a go-ahead.

In Claude Managed Agents, a permission policy governs tool calls, and each tool-use event reports the outcome as its evaluated permission (`$event->evaluatedPermission` in the PHP SDK). The value is `ask` in two cases: the policy is `always_ask`, or the policy is `auto` and it made no determination for that call. The choir's agent was created with `auto`:

```php
use Anthropic\Beta\Agents\BetaManagedAgentsAgentToolsetDefaultConfigParams;
use Anthropic\Beta\Agents\BetaManagedAgentsAutoPolicy;

$defaults = BetaManagedAgentsAgentToolsetDefaultConfigParams::with(
    permissionPolicy: BetaManagedAgentsAutoPolicy::with(),
);
```

An `auto` agent can therefore still pause, and its event loop needs code that answers `allow` or `deny`. Unattended runs answer `deny`; allowing every paused call is never right. This `::with()` form needs PHP SDK 1.0.0 or later, as earlier versions require a `type:` argument on most such calls.